Devon, a junior platform engineer at a media company, is writing a script that prints an identifier beside the origin of each Claude setting in Slack. For two of the possible origins he cannot find any field to print, and he wonders whether he has missed something.

Nothing is missing. In the Anthropic Terraform provider's `anthropic_beta_claude_tag_slack_workspaces` data source (the provider is in public beta), `items.sources` names the settings level each setting comes from. Under `items.sources.guest_policy` and `items.sources.instructions`, the `default` and `slack_default` levels have no nested fields in the schema.

The other four levels each carry an identifier:

- `slack_channel` has `slack_channel_id`, starting with `slch_`.
- `slack_parent_channel` has `slack_channel_id`, also starting with `slch_`.
- `slack_workspace` has `slack_workspace_id`, starting with `slws_`.
- `slack_grid_channel` has `slack`, holding Slack's own `channel_id` and `workspace_id`.

For `default` and `slack_default`, Devon's script can print the level's name alone.